**Relinking isn't always the cure**

A suspended customer organization makes a refresh token unusable only for as long as the suspension lasts, so unlinking the customer or discarding the token would be a mistake. In Linked billing, part of the Claude Platform OAuth beta, a suspension surfaces as `invalid_grant` from `auth.claude.com`, with no reason in the response. Anthropic support, or your account team if you have one, can confirm it. If every customer's refresh failed that way simultaneously, search your own side for something like an archived workspace. Meanwhile, send no more refreshes for an affected customer.